A quant developer wants his workflow to stop automatically when a generated valuation workbook contains broken formulas, and to tell him which cells to open. He needs to know what the checker reports.

The `recalc.py` script from the `xlsx` skill, used by the dcf-model skill in Anthropic's anthropics/financial-services repository, returns JSON. The `status` field is "success" or "errors_found", `total_errors` is the error count, and `total_formulas` is the number of formulas in the file. When errors are found, `error_summary` gives a `count` and cell `locations` for each error type:

```json
{
  "status": "errors_found",
  "total_errors": 2,
  "total_formulas": 42,
  "error_summary": {
    "#REF!": {
      "count": 2,
      "locations": ["DCF!B25", "DCF!C25"]
    }
  }
}
```

He can branch on `status` and read `locations` to find the cells. The dcf-model skill requires fixing all errors and re-running the script until the status is "success".